Making changes across a whole Claude Console organization from the command line takes more than a usual sign-in, which is confined to one workspace. It takes the `org:admin` scope, available to a person with the admin role. To request that scope in addition to the ones an `ant` CLI sign-in asks for anyway, pass the `--admin` flag to the login command. Here it is with a separate profile named `admin`:

```bash
ant auth login --profile admin --admin
```